`message_start`, `message_stop` and `content_block_delta` differ in how often a Claude Messages API stream emits them. `message_start` carries the message metadata and appears a single time, at the beginning. `message_stop` means that the message is complete and also appears a single time, at the end. `content_block_delta` is the repeating one, firing for each token or chunk of content. A TypeScript `for await` loop over `client.messages.stream()` meets one of each boundary event, with the deltas in between.